Searching US government contracting data from Claude is the purpose of one plugin in the Claude marketplace. A user who wants Claude to look through contracting information from the United States government would find that plugin under the name Tango. The entry sits at claude.com/marketplace/plugins/tango, and it describes the plugin as a server that AI agents use to reach federal procurement information.